A product manager at a travel booking company is writing a plan for next year. His leadership asks whether the standard behind their Claude integration has ongoing backing, and what its latest revision is supposed to do for customers.

Anthropic addressed both points on July 28, 2026, when MCP 2026-07-28, a spec release of the Model Context Protocol (MCP), went live. It said the release's stateless core, standardized extensions and hardened auth would help developers bring more applications to Claude, with a lower-friction, more consistent end-user experience.

On future backing, Anthropic said it would continue investing in two areas: MCP as an open standard alongside the community, and the Claude features that make MCP more accessible and effective in production. Both statements are forward-looking, so the plan should cite them as Anthropic's stated expectation and intention on that date.